"Kanban Board Drag and Drop" is test scenario 3 in `prompts/canopy/BUILD_PLAN.md`, the specification for the Canopy project management app in the archived anthropics/riv2025-long-horizon-coding-agent-demo repository. It opens a project with an active sprint and expects the Board view to show four columns: To Do, In Progress, In Review and Done. The tester creates an issue straight from the board with the + in a column header, drags an issue from To Do to In Progress, and refreshes the page to confirm that the status change persists.